`.mcp.json` is the file that configures a project's MCP (Model Context Protocol) servers in Claude Code. It goes at the repository root, not inside `.claude/`, and its servers are listed under the `mcpServers` key. Two mistakes keep the servers from ever loading: placing the file under `.claude/`, and putting the servers under a top-level `servers` key, which is the layout VS Code's `mcp.json` uses.